**Q: I'm running the MCP Inspector Docker image with `--cli`. There's no web server in that mode, so won't Docker mark the container unhealthy?**

It won't. The `HEALTHCHECK` built into the MCP Inspector image reads the container's arguments, recognizes `--cli` and `--tui`, and reports healthy for as long as those modes are running, since neither has a web server to probe.

In web mode the check works differently: it probes the web UI at whatever address the `HOST` variable binds. When you have set both `INSPECTOR_TLS_KEY_PATH` and `INSPECTOR_TLS_CERT_PATH`, the probe talks to the UI over `https`.